A travel agency runs its booking tools on Kubernetes in production and on a single Docker host for trials. The operator wants one quick command set per environment to see whether each link to Claude came up.

With an MCP tunnel in Claude Enterprise installed through Helm under the name `mcp-tunnel`, list the pods and search the tunnel client's log:

```bash
kubectl -n mcp-tunnel get pods -l app.kubernetes.io/component=gateway
kubectl -n mcp-tunnel logs -l app.kubernetes.io/component=gateway -c tunnel-client --prefix --tail=-1 |
  grep -E "relay authenticated|at capacity"
```

Each pod should show `2/2` under `READY`. With Docker Compose, run this in the deployment directory:

```bash
docker compose logs tunnel-client | grep -E "relay authenticated|at capacity"
```

In both, expect `relay authenticated` lines, meaning Anthropic accepted the connect token, that list your route names, and no `at capacity` line. Research preview tunnels in claude.ai need release 3.0.0 or later.